**Is it still true that the Anthropic SDKs attach both the key and the token when you configure both? That's what I remember from last time I read the C# and Java code.**

That was the behavior of C# v12, Go v1 and Java v2: a client holding an API key and an authentication token sent each one in its own header. The SDK versions that use Claude API version `2026-10-21` (C# v13, Go v2, Java v3) hold exactly one credential per client, because the key and the token now share a header. Supplying two in code is an error. C# throws an `ArgumentException`, Java's `build()` throws an `IllegalStateException`, and in Go every request from that client fails. Decide which credential the client should use and pass only that one.